Two tickets reach a game studio's help desk within an hour. A producer typed her address at the Claude login, came back from Okta, and was told "Check which account you're signed in to." A backend engineer cannot finish signing in from his terminal because the tool complains that emails don't match.

Both are symptoms of an Okta SSO/SCIM email mismatch, which applies to Claude Enterprise plans and Console organizations using SCIM provisioning. The producer's message appears when the single sign-on (SSO) callback shows a different email than the one entered at login. The engineer is seeing a Claude Code authentication failure, in which the Claude Code CLI shows an email mismatch error during the authentication flow.

Claude matches logins to provisioned seats by exact email. The help desk should have the Okta administrator compare the SCIM mapping under Provisioning → To App with the email sent under Sign On.